The handler behind an elevator-maintenance assistant crashed on a negative number. It had received this request for a saved service history:

```json
{
  "command": "view",
  "path": "/memories/tower_b.txt",
  "view_range": [40, -1]
}
```

The request is valid for the Claude memory tool, whose commands the application executes. `view_range` limits a text-file view to certain lines. In `[start_line, end_line]` form it returns that span, so `[1, 10]` gives the first ten lines. A second value of `-1` means through the end of the file, so this call asks for line 40 onward.

The fix should cover two more cases. `view_range` is optional and may be missing entirely. The same `view` command also serves directories: when `path` points to a folder such as `/memories`, the handler returns a listing instead of file contents.